A travel startup is adding an itinerary helper to its website. The quickest prototype puts the Claude secret in the page's JavaScript and calls Claude whenever a visitor clicks "Plan my trip." It is about to go public.

A web app should call the Claude API from its own back end, and code in users' browsers should not make the call. The reason is exposure: anyone who uses a webpage can read a credential that sits in that page's code, so every visitor could copy the startup's API key.

The typical arrangement has three parts:

1. The web front end sends the visitor's trip details to the startup's back end.
2. The back end holds the credential.
3. The back end calls the Claude API.

With this layout, the page delivered to the browser contains no Claude credential.